Suppose an agent needs the CLAUDE.md, skills, hooks, and permissions kept in your home folder's `~/.claude/` as well as those in the working directory's `./.claude/`. In the Claude Agent SDK, list both the user and project sources in `settingSources`, as this TypeScript call does. Python code passes `ClaudeAgentOptions(setting_sources=["user", "project"], allowed_tools=["Read", "Edit", "Bash"])` to `query()` from `claude_agent_sdk` for the same result.

```typescript
import { query } from "@anthropic-ai/claude-agent-sdk";

for await (const message of query({
  prompt: "Help me refactor the auth module",
  options: {
    settingSources: ["user", "project"],
    allowedTools: ["Read", "Edit", "Bash"]
  }
})) {
  if (message.type === "result" && message.subtype === "success") {
    console.log(`\nResult: ${message.result}`);
  }
}
```